Platform lead Owen keeps Claude from reading files outside each project's folders. After an update, developers report more prompts for shell commands, and a few outright refusals, even in modes that rarely interrupted them.

The cause is a tightening of `permissions.blockReadsOutsideWorkingDirectories` in Claude Code 2.1.327 (November 17, 2026). That release changed the setting in these ways:

- In bypass permissions mode and auto mode, it asked about more Bash commands.
- In auto mode, it denied some Bash commands.
- It refused more Bash commands that name a path under a Read or Edit deny rule, where it used to ask.

Owen can tell his developers that these results come from the setting. When a command is refused rather than prompted, he can check whether it names a path covered by a Read or Edit deny rule.